An adult-education teacher takes roll by hand at the start of each evening class on Zoom and keeps missing latecomers. The school's IT assistant offers to record arrivals automatically, with names and times.

The assistant uses `meeting.participant_joined`, the Zoom WebSocket event triggered when a participant joins a meeting. In the sample from the partner-built Zoom plugin's WebSockets event reference (Anthropic's knowledge-work-plugins repository), `payload.object` identifies the meeting and also contains a nested `participant` object:

```json
"participant": {
  "id": "participant123",
  "user_id": "user456",
  "user_name": "John Doe",
  "email": "john@example.com",
  "join_time": "2024-01-25T10:02:00Z"
}
```

Its five fields are `id`, `user_id`, `user_name`, `email` and `join_time`. Because of the nesting, the attendee's name is at `payload.object.participant.user_name`, while `payload.object.id` belongs to the meeting. The assistant writes `user_name` and `join_time` to the roll each time someone arrives.